A network engineer at a shopping centre keeps a record of every outside service that the company's tools talk to. A colleague has just added a plugin to Claude for the centre's electric car chargers, and he needs the address it reaches so that he can add it to his notes. The plugin is Monta, from the Claude marketplace, and it includes one connector, named Monta API. That connector connects to:

```
partner-api-mcp.monta.app
```

The plugin's listing says it links Claude to Monta's hosted MCP server, so the server is run by Monta and not inside the shopping centre. Through it, Claude can list sites and charge points, inspect charges and pull reports. The connection needs a Client ID and Client Secret created in Monta Hub, and the user runs `/monta:setup` after installing.